An admin at a terminal, or an automated job running on a platform with an identity provider, can manage a Claude Console organization with a credential that lasts only a short time. Calls made with it act as that person or as a service account. The credential is a token carrying the `org:admin` scope, and that scope alone does not permit calls to Claude.